**`memory_store` limits for self-hosted sessions on partner platforms**

`memory_store` resources cannot be combined with `self_hosted` Claude Managed Agents (beta) environments on two platforms. On Claude Platform on AWS, attaching a memory store to such a session is rejected at session create. On Claude Models on Google Cloud (Anthropic managed), memory stores aren't supported for self-hosted sessions either. The limit concerns self-hosting only: `cloud` environments on both platforms attach memory stores as usual.